Your bucket's region does not decide where you look for Anthropic's role activity. With Enterprise Frontier Safeguards, a beta on Claude Platform on AWS, the `AssumeRole` calls into the IAM roles created by your storage setup are reviewed in one place, whichever region holds the bucket. That place is **Event history** in AWS CloudTrail in `us-east-2`. To also record reads, writes and deletes of objects, follow the guidance called "Anthropic's calls in AWS CloudTrail".